**Presenter view in Claude Slides? Or do I have to export first?**

You don't need to export. Claude Slides has a Present option that plays the deck full screen from inside Claude. For a presenter view, choose Present with speaker notes, which opens a second window containing your notes, a clock, and both the current slide and the next one.

That second option has one condition: the deck must have speaker notes first. You can ask Claude to write them or type your own under each slide. Once notes exist, Present with speaker notes gives you the extra window.